`session.id` forms the final path segment of a Claude Managed Agents session's trace URL on `platform.claude.com`. The workspace segment earlier in the path reads `default`, which is right only when the API key belongs to the Default workspace. Keys from any other workspace need that workspace's ID in its place. In Python, for a Default workspace key:

```python
print(f"Trace: https://platform.claude.com/workspaces/default/agents/sessions/{session.id}")
```